Late on a Friday, a freelance developer named Henrik installed a vector database plugin for a client project, and something in his setup is not working. He is unsure whether he missed a step.

The Pinecone plugin for Claude Code has a slash command meant for this situation:

```
/pinecone:help
```

Its listing describes the command as providing setup guidance and troubleshooting. It serves two moments: when a user is configuring the plugin for the first time and wants direction, and when something has gone wrong and needs diagnosing. Henrik's problem sits between those two, so the same command applies. He types /pinecone:help in Claude Code, which is where the plugin's other commands, /pinecone:quickstart and /pinecone:query, also run.